The summarizer that a textbook company built for Claude Science conversations keeps missing the conclusions. Its developer asked for 1,000 messages per request, got 340 back, and let the code assume that a partly filled page must be the last one.

On the Compliance API local session messages endpoint, for Claude Enterprise organizations, page length tells you nothing about the end. `limit` defaults to 100 and can go up to 1,000, but a page can close early once the response hits its size limit. The only end signal is `next_page` being `null`. Until then, send each `next_page` value back as `page`:

```bash
curl --fail-with-body -sS \
  "https://api.anthropic.com/v1/compliance/apps/sessions/local/clls_01HxKpLmNoPqRsTuVwXyZaBc/messages?limit=1000&page=$NEXT_PAGE" \
  -H "x-api-key: $ANTHROPIC_COMPLIANCE_ACCESS_KEY" \
  -H "anthropic-version: 2026-10-21"
```

Change the loop's exit test from "fewer messages than `limit`" to "`next_page` is `null`".